**`storage_verification_failed` on workspace creation. How do I find out what's wrong with our storage?**

Look at `failed_checks` in the error, which lists what you need to fix. The Claude API's beta Create Workspace endpoint (`POST /v1/organizations/workspaces`) returns `storage_verification_failed` with HTTP 400 when the External Storage, meaning the customer's own storage named in the request, doesn't pass verification.

The failed request changes nothing, so there is no partial result to undo. Work through the items in `failed_checks`, then send the create request again. External Storage is configured through `inference_data_privacy`, so the retried request still needs `efs-2026-10-01` in the `anthropic-beta` header.